Claude for Financial Services supports two PowerPoint tasks. The first is creating slide decks for investment committees and boards. The second is converting PDF or Word documents into PowerPoint files. PowerPoint creation comes with a limitation that users should know in advance: support for complex templates and formatting is limited.